A candle maker running a month-long sale wants all the related posts grouped together in HubSpot. The social-content-engine skill in Anthropic's Small Business plugin has Claude create a campaign first, on an account with Marketing Hub Professional or higher:

```
POST /marketing/v3/campaigns
{
  "name": "Summer Sale 2026 — Social",
  "startDate": "2026-06-01",
  "endDate":   "2026-06-30",
  "currencyCode": "<Currency from the Business context block, e.g. AUD>",
  "utm": {
    "source": "social",
    "medium": "owned",
    "campaign": "summer-sale-2026"
  }
}
```

The request names the campaign, sets its start and end dates, and includes a `utm` object with source, medium and campaign values. The `currencyCode` is taken from the currency recorded in the Business context block. HubSpot responds with `{ "id": "<campaign_id>", ... }`, and Claude saves that `id` so that each social post can be associated with the campaign.